**An empty troubleshooting field in every logged response**

While looking into costs for a language-tutoring app, Priya sees `"diagnostics": null` in every logged response. She concludes that the prompt cache, which reuses the opening part of a prompt from an earlier request, must be working perfectly.

That conclusion doesn't follow yet. In the beta Messages API (`POST /v1/messages`), the response's `diagnostics` field carries request-level diagnostics, and it is `null` in two different cases. In the first, the request never supplied `diagnostics`. In the second, the request supplied it and no prompt-cache divergence was detected.

Priya should look at what her app sends. If the requests have no `diagnostics` parameter, the `null` tells her nothing about caching. Once they supply it, with `diagnostics.previous_message_id` identifying the earlier request to compare against, a `null` response value means that no divergence was detected.